**Field names and values, please: CMEK check events in CloudTrail**

*Claude Enterprise, key in AWS KMS. I know the denials from Anthropic's checks are expected. Just give me what to match.*

Match all three of these together:

```text
resources.ARN = arn:aws:kms:<REGION>:<AWS_ACCOUNT_ID>:key/<KEY_ID>
userIdentity.accountId = 915198916910
requestParameters.encryptionContext.associatedData = Y21lay12YWxpZGF0aW9u
```

Fill in the region, AWS account ID, and key ID of your own customer-managed encryption key (CMEK) in the first line, and use the other two values exactly as written. Combine the conditions with AND. The `associatedData` value isn't sufficient alone, because any caller can set it. The same three values apply on Claude Platform, where each check likewise adds four expected access-denied errors to CloudTrail.